**How a sandbox without DNS finds its Claude Managed Agents server**

Name lookups are unavailable to a sandbox pod when self-hosted Claude Managed Agents on Kubernetes runs with `egress.mode: closed`. The pod still has to reach the server, so you supply the server's IP address under `egress.closed.hosts` in `cma-values.yaml`. That value is the Service's `clusterIP`, which you read after installing the server with `kubectl -n cma-server get svc cma-server -o jsonpath='{.spec.clusterIP}'`.

One setting changes the Service's name: with `earlierNames: true` in the server values file, it is `cma-onprem`. The lookup and the host entry's `name` must then both use `cma-onprem`.